`cannot unmarshal !!seq into map[string]string` is the error with which mcp-proxy, Anthropic's proxy in an MCP tunnel, exits when its `routes` setting was written as a YAML list. According to the `/create-docker-mcp-tunnel` command in the mcp-tunnels plugin, `routes` has to be a map from subdomain to upstream URL rather than a list of objects:

```yaml
routes: { name: http://host:port }
```